**Automating a Zoom meeting from creation to cancellation**

Scheduling, rescheduling, listing and cancelling Zoom meetings can be gathered behind one object that holds an access token. In the partner-built Zoom plugin's meeting-lifecycle example, scheduling is `createScheduledMeeting`, and rescheduling is `updateMeetingTime`, which sends nothing but a new `start_time`. Listing is `getUpcomingMeetings`, which filters all meetings down to those starting after the current time. Cancelling is `cancelMeeting`, a delete whose `schedule_for_reminder: true` option is intended to produce a cancellation email. The class holding these methods is `MeetingManager`.

```javascript
async cancelMeeting(meetingId) {
  await this.deleteMeeting(meetingId, {
    schedule_for_reminder: true  // Send cancellation email
  });
  console.log(`Cancelled meeting ${meetingId}`);
}
```